During a design review for a remote tutoring app, a UX designer asks how the grid of faces on the Android screen learns that a student has arrived or that someone's video has changed. She can see how taps travel into the app, but not how news travels back out.

In the Android architecture described by the partner-built Zoom plugin for Claude, found in Anthropic's knowledge-work-plugins GitHub repository, the return route is events. The Zoom Video SDK for Android emits participant and media events, labeled "Participant/Media Events", and these flow back to the Android UI layer. The whole arrangement forms a loop: the UI calls the Session ViewModel/Controller, the controller calls the SDK, the SDK emits events, and the events reach the UI. The plugin's design guidance builds on this loop by advising that the UI be driven from SDK event streams to avoid stale participant state.